`mail.recipients` is the list of addresses that receive alert email from a self-hosted Claude Managed Agents server. Every email goes to all the addresses in the list, and each recipient sees the others. The setting lives in the server's settings file under the `mail` block, and the addresses carry no display name.

```yaml
mail:
  host: smtp.example.com
  from: cma-server@example.com
  recipients:
    - alerts@example.com
```